After one test call, the engineer behind a bike shop's repair assistant is puzzled. She changed her TypeScript request so that the shop's long service manual would be cheaper to resend, ran it once against `claude-opus-5-6`, and saw an ordinary full charge. She had told the owner to expect a bill 90% smaller.

The charge is normal for prompt caching in the Claude API, which she enabled with a top-level `cache_control: { type: "ephemeral" }` on `client.messages.create`. A first request is billed at full cost, and only subsequent requests get the discount. That discount also covers just the cached portion, so anything outside it is not reduced. Its size is on the order of 90%, but the price of a cache read differs by model, so no single percentage holds everywhere. Her forecast for the owner should use the cache read price of the model she calls.